**Checking a model ID against Managed Agents support**

To confirm that a model works with the feature, compare its exact ID with the supported set. IDs from the 4 series are `claude-opus-4-8`, `claude-opus-4-7`, `claude-opus-4-6`, `claude-sonnet-4-6`, `claude-opus-4-5-20251101` and `claude-haiku-4-5-20251001`. IDs from the 5 series are `claude-fable-5-2`, `claude-mythos-5-2`, `claude-fable-5-1`, `claude-mythos-5-1`, `claude-fable-5`, `claude-mythos-5`, `claude-opus-5-6`, `claude-opus-5-5`, `claude-opus-5`, `claude-sonnet-5-6`, `claude-sonnet-5-5`, `claude-sonnet-5` and `claude-haiku-5-5`. One more, `claude-mythos-preview`, has no version number in its ID. Together these twenty are the models supported for session operations in Claude Managed Agents, which is in beta.